Sonnet, as measured in the README of the contracts skill in Anthropic's Claude for Healthcare plugin, scored 84% on paraphrase recall and 87% on chain resolution in family mode (an amendment family grouped into one extraction call). Its 500-document sweep took 565 seconds on the single test machine, an 18-core laptop, and 9% of documents needed rescue. Reader agents, which handle documents the direct sweep couldn't finish, recovered the paraphrase gap (96% measured), at about 4× the wall-clock time.